**Q: I figured MCP has a "system" role alongside user and assistant. Which roles does the schema actually allow?**

Only two. The Model Context Protocol (MCP) 2026-07-28 schema defines `Role` like this:

```ts
Role: "user" | "assistant"
```

`"system"` is not a member of that union, and the type has no open-ended `string` option either. A `Role` represents the sender or recipient of messages and data in a conversation, so it can describe who something is meant for as well as who produced it. One place where the type appears is the optional `audience` field of `Annotations`, an array of `Role` values describing the intended audience of an object or data. Content useful to both parties can list both entries, as in `["user", "assistant"]`.